**If Claude Haiku 5.5 is rated "Fastest," why do my response times vary so much?**

*Some calls return quickly, others drag. I assumed the rating meant a fixed speed.*

The rating is comparative: it ranks models against the rest of the current lineup. Claude Haiku 5.5 sits at the top as Fastest, Claude Sonnet 5.6 is rated Fast, and Claude Opus 5.6 and Claude Fable 5.2 are both rated Moderate.

It doesn't promise a particular response time. Actual latency depends on three things in each request: how long the prompt is, how long the output is, and the thinking effort. Claude Haiku 5.5 uses adaptive thinking steered by the effort parameter, which defaults to `medium` on the Claude API. Compare those three factors between your quick calls and your slow ones.